**Pull request description: split the Foundry model picker by hosting option**

**Problem.** Our settings screen offers one model list for "Microsoft Foundry" when a user enables an agent that depends on interleaved thinking, Claude's reasoning between tool calls on the Messages API. Support for the feature depends on who hosts the deployment, so a single list is wrong for half of the cases.

| Hosting option | Available | Beta |
| --- | --- | --- |
| Hosted on Anthropic | 17 models | 2 models |
| Hosted on Azure | 7 models | 1 model |

**Change 1: hide ten models on Azure.** All Claude Fable models (5.2, 5.1, 5), all Claude Mythos models in the list (5.2, 5.1, 5), Claude Opus 5.6, Claude Opus 4.7, Claude Opus 4.6 and Claude Sonnet 4.6 are Available on Anthropic-hosted Foundry and on Claude Models on Google Cloud (Google managed). Azure-hosted Foundry lists none of them.

**Change 2: correct the beta group.** It keeps Claude Opus 4.5 and Claude Haiku 4.5 for Anthropic-hosted Foundry, the same pair as on Google-managed Google Cloud. For Azure-hosted Foundry it shrinks to Claude Haiku 4.5.

**Change 3: add help text to beta entries.** The text reads: "A beta header unlocks an experimental feature or new model capability that is not yet in the standard API. This model reasons between tool calls only when the request combines extended thinking, which is deprecated, with the beta header `interleaved-thinking-2025-05-14`."

**Reviewer note.** Please confirm that choosing Claude Opus 4.5 or Claude Haiku 4.5 applies both settings, because these two models do not interleave with either setting alone.